**`client.beta.sessions.events.send` also carries system messages**

`client.beta.sessions.events.send` is the Python SDK method for sending events, such as `user.message` and `user.interrupt`, to a Claude Managed Agents (beta) session. A `system.message` goes through it as well. Here `client` is the SDK client and `session` is an existing session:

```python
client.beta.sessions.events.send(
    session.id,
    events=[
        {
            "type": "system.message",
            "content": [
                {
                    "type": "text",
                    "text": "The user's current timezone is America/New_York.",
                },
            ],
        },
    ],
)
```

The call gives the agent the user's timezone as system-level context. It succeeds only if the agent's primary model supports `system.message`.